New team members don't have to wait for a bank transfer before their seats on self-serve Claude Enterprise become usable. Suppose an organization that pays by ACH bank transfer goes from 20 seats to 25. The five extra seats are available at once, and Anthropic issues an invoice covering them. That pairing of an invoice with immediate availability is how a seat count increase works for self-serve Enterprise organizations on ACH.